A bike shop manager is nervous about letting an assistant touch prices. If he says "try ten percent off helmets" while thinking aloud, will customers see the discount straight away? With the reference merchant agent in anthropics/commerce-agents, they will not, because every write begins as a staged change, which is a recorded proposal that leaves the live store alone.

Five tools do the staging: `stage_listing_update`, `stage_price_update`, `stage_inventory_action`, `stage_promotion` and `stage_campaign`. Each one returns the staged record and a note, and emits a `change_update` event. Live state is untouched until `apply_change` runs, and that tool performs the platform write. The helmet discount would therefore exist only as a staged record after the first step, and the shop's real prices would move only when `apply_change` succeeds for that change.